Mei maintains a payments library. Her automated risk rating sees the diff, but judging a one-line change often means looking at the calling code, which the diff doesn't show. She has been asking authors to paste that code into their descriptions.

Her rating is a custom classifier in Claude Approvals, which is in public beta on Team and Enterprise plans. A classifier is a question about a pull request that a model answers, defined in `.claude/classifiers/<name>/def.yml`. Listing `code` under `tools` in that file lets a run read beyond the diff. The run gets read-only copies of files at the pull request's head and on the default branch.

Those copies leave some files out, such as `CLAUDE.md`, `AGENTS.md`, `.claude/`, `.mcp.json`, and files whose names end in `.pdf`. Mei's prompt shouldn't rely on `code` supplying a PDF spec or her `CLAUDE.md`.